When a conversation with Claude gets one refusal after another from the same model, check what the app is still sending as history. An earlier streaming refusal, where a safety classifier stopped a response as it streamed, influences the requests that follow it. The repeated refusals persist while the declined turn from that earlier exchange is part of the history.